**Token passthrough is forbidden in MCP**

Token passthrough describes what happens when a Model Context Protocol (MCP) server uses the MCP client's credentials for a third-party service. It is forbidden: under specification version 2026-07-28, an MCP server MUST NOT use the client's credentials that way. For external authorization via URL mode elicitation, which directs the user to an external URL, the user MUST authorize the MCP server directly. That interaction happens outside the MCP protocol and does not involve the MCP client.